The Plugins API leaves out plugins that Anthropic published, so finding one's ID takes a workaround with a Claude Tag Bundle, which loads plugins into Claude's Slack sessions:

1. Read the plugins of a Bundle that should run the plugin.
2. Add the plugin to that Bundle in claude.ai.
3. Read the Bundle's plugins again and take the new ID.

That ID works with other Bundles too. The reads use the Claude Tag API, which is in beta and for Claude Enterprise organizations only.